When an MCP server reads an API key from an environment variable such as `ROOMS_API_KEY`, the place Claude Code stores that key matters, since any holder of the file can read it. The project-scope file `.mcp.json` is shared with everyone who clones the repository, so a key doesn't belong there. The user-scope file `~/.claude.json` lives outside the repository and isn't committed. To store a key there, combine `--scope user` with the `--env` option of `claude mcp add`, replacing `YOUR_KEY` with the real key:

```bash
claude mcp add --env ROOMS_API_KEY=YOUR_KEY --scope user rooms -- uvx --from "mcp[cli]==2.4.0" mcp run /path/to/server.py
```